Per-region storage in Enterprise Frontier Safeguards (EFS, beta) on Claude Models on Google Cloud (Google managed) consists of one Cloud Storage bucket and, if the platform created one, one encryption key. All end customers in the platform's project share them. If the `us` bucket or the key saved for `us` becomes unavailable, each end customer who uses it is affected. End customers who don't rely on that bucket or key are unaffected.